How formal should a founder sound when posting company news on a professional social network? One who sells to businesses worries that a chatty post looks unserious and a stiff one goes unread. The brand-voice-enforcement skill in Tribe AI's Brand Voice plugin answers with three tone settings in its LinkedIn post example, which uses a fictional B2B SaaS company.

Formality is LOW-MEDIUM: casual enough for LinkedIn, professional enough for B2B. Energy is HIGH, carried by short sentences and a bold opening statistic. Technical depth is LOW, so the post focuses on outcomes and stays accessible to any reader. In the example, a fictional feature called Signal Score is explained as prioritization that tells reps "exactly which deal to work next, and why," and the post ends with the short line "Link in comments." The founder can follow the same settings with his own facts.